The Connectors API, which includes the Approve Connector Request endpoint for granting members' requests for a directory connector, is in beta. Only Claude Enterprise organizations can use it. Claude Platform (Claude Console) organizations do not have access to it, and neither do organizations that have HIPAA readiness enabled.